The Claude API and Claude Models on Google Cloud (Anthropic managed) share the same header requirement for the MCP connector, the beta feature that connects the Messages API to remote Model Context Protocol (MCP) servers. A beta header gives a request access to a feature before it becomes part of the standard API. On these two platforms, the request must carry one of three values:

- `mcp-client-2026-11-21`
- `mcp-client-2026-09-15`
- `mcp-client-2025-11-20`